`auth.refresh.token_endpoint_auth` holds the token endpoint authentication parameters in an update to an MCP (Model Context Protocol) OAuth vault credential, sent to the Claude API's beta Update a Credential endpoint. Its `type` is `"client_secret_basic"` for HTTP Basic authentication or `"client_secret_post"` for POST body authentication. Each form has an optional `client_secret`, which replaces the stored OAuth client secret; with `client_secret_basic` it is 1 to 512 characters. The credential must already use one of these two types, and it keeps its current one.

```json
{
  "auth": {
    "type": "mcp_oauth",
    "refresh": {
      "token_endpoint_auth": {
        "type": "client_secret_basic",
        "client_secret": "NEW_CLIENT_SECRET"
      }
    }
  }
}
```